**First week with the Anthropic Python SDK. Where do the beta flag and the display option go if I want Claude's progress lines printed in my terminal?**

Those progress lines are thinking titles, a Messages API beta. Both settings are arguments to `client.beta.messages.stream`: the beta name goes in `betas`, and the display option sits inside `thinking`.

```python
import anthropic

client = anthropic.Anthropic()

with client.beta.messages.stream(
    model="claude-opus-5-6",
    max_tokens=16000,
    betas=["thinking-display-titles-2026-12-01"],
    thinking={"type": "adaptive", "display": "titles"},
    messages=[{"role": "user", "content": "Plan a staged rollout of a new search index."}],
) as stream:
    for event in stream:
        match event.type:
            case "thinking":
                print(event.thinking, end="", flush=True)
            case "text":
                print(event.text, end="", flush=True)
```

Titles appear in `event.thinking` on `"thinking"` events, and the answer arrives in `event.text` on `"text"` events. Omitting `betas` returns a 400 error. Some thinking events hold an empty string, which a status label should skip.